Reviewing logs for an astronomy club's newsletter agent, a volunteer notices something uneven. Attempts to open an observatory's page produce a visible error, while searches finish normally and simply never mention that observatory.

One cause explains both symptoms. The agent runs on Claude Managed Agents in an environment (a reusable container template) with `limited`, deny-by-default networking, and the observatory's host is not matched by `allowed_hosts`. The two web tools handle unmatched hosts differently. A `web_fetch` call for a URL on such a host returns an error result to the agent. `web_search` omits results from such hosts, so the sign of trouble is missing content. Adding the host fixes both:

```json
{
  "networking": {
    "type": "limited",
    "allowed_hosts": ["observatory.example.com"]
  }
}
```

The host should also be listed in each tool's `allowed_domains`, on its `configs` entry in the agent toolset. The new `allowed_hosts` entry opens that host to the sandbox as well.